`Cancel` and `ListAutoPaging` sit alongside `New`, `Get` and `ResultsStreaming` on `client.Messages.Batches` in the Claude Go SDK. That service wraps the Message Batches API, which runs Messages API requests asynchronously. `Cancel` acts on a single batch, identified by its ID. `ListAutoPaging` takes no batch ID and returns an iterator over the batches that already exist.

```go
canceled, err := client.Messages.Batches.Cancel(ctx, batch.ID, anthropic.MessageBatchCancelParams{})

iter := client.Messages.Batches.ListAutoPaging(ctx, anthropic.MessageBatchListParams{Limit: anthropic.Int(20)})
```